How feasible is a research idea, and how much would it change? A scientist can answer with two scores: potential impact from 1 (incremental) to 5 (transformative), and likelihood of success from 1 (very risky) to 5 (highly feasible). Claude is told to request these ratings during Phase 1 of a workflow and then, in Phase 2, to guide the user through whichever ideation prompts suit their responses. This is the Intuition Pumps workflow, found in the scientific-problem-selection skill of Anthropic's Bio-Research plugin.